# Pull request: stop showing "Link again" on every `user_profile_not_billable`

**Problem.** Our app bills Claude API requests to customers through linked billing (Claude Platform OAuth, beta). Today any 403 `user_profile_not_billable` prompts the customer to relink. Relinking the same organization can repair just one cause, the one about operator-only authentication, so most of these prompts can't help.

**Change.** The handler now walks the causes in this order.

1. *Credential.* The request must authenticate as the app's operator service account (the service account chosen for the OAuth app in the Claude Console) or with a customer's access token. An API key that isn't bound to a service account is refused. A service account that operates no OAuth app, such as an operator we replaced, is refused as well. We alert our own team and show the customer nothing about linking.
2. *Operator-only authentication.* When this setting is off, nothing but the customer's own access token can bill them, and a request from our service account alone fails even though the customer shows as **Linked**. We resend with their token, refreshing the OAuth tokens first if it has expired. The relink prompt appears only if we hold no refresh token or the refresh returns `invalid_grant`.
3. *Customer's organization.* We can't see its status, so the UI asks how the organization pays for Claude API usage. It must pay Anthropic directly. Some organizations billed through a cloud marketplace manage to link, and every request billed to them then gets this 403. A new organization that hasn't set up billing also lands here and needs to buy credits.
4. *Escalation.* With a **Linked** customer and a correct request, the cause is something only Anthropic can see. We send a refused request's ID to Anthropic support, or to our Anthropic account team if we have one.